**Can my code parse values out of Claude Opus 5.6 thinking summaries?**

*I turned on `display` and the `thinking` blocks now have readable text. I'd like to pull file names out of it and drive the next step.*

Don't build logic on them. What Claude Opus 5.6 returns in those blocks is a summary, not the model's original wording, and it's meant only for display. That holds for both `display` values: `"summarized"` and `"updates"` (beta, with the `thinking-display-updates-2026-08-18` header).

To show them, walk through the response content in order and render every `text` block plus every `thinking` block that isn't empty. You can also prompt the model for progress updates, the term for text between tool calls that's longer than a sentence or two.